**Can someone give me the full menu of ways to bound a long-running Claude API task?**

There are six, arranged as three pairs by the unit they count. In each pair, the stop is enforced outside the model and hidden from it, and the signal is a count the model can see but that nothing enforces.

- **Tokens:** the stop is `max_tokens`, and the signal is a task budget.
- **Calls:** the stop is a cap on calls per task, and the signal is a last-call message telling Claude its next call is the final one.
- **Seconds:** the stop is a task timeout, and the signal is the elapsed time shown to the model.

`max_tokens` covers one response, while a task budget counts across the loop. Use a stop and a signal together, because each leaves a gap alone.